A session budget in Claude Managed Agents (beta) caps what a session spends, and workflow runs are included in that cap. A workflow run is the background execution of a program that runs many agents, and every agent in it uses tokens, so set a budget when you use dynamic workflows. The budget's amount is expressed in cents, which means "500" is $5.